A nonprofit's lone IT generalist exports prompts and responses in his traces, and some spans are bigger than he wants his small collector to store.

He can cap them with `traces.max_content_bytes` on `anthropic_beta_telemetry_destination`, the resource for an OpenTelemetry destination in the public beta Anthropic Terraform provider. The number is the most bytes of content that one exported span can contain, from 1 up to the API's maximum.

```terraform
traces = {
  content_mode      = "content"
  max_content_bytes = 4096
}
```

The value 4096 is his own choice. Setting `null` puts no bound on the content, so only the API's maximum applies, and leaving the argument out on create is the same as `null`. If he picks a value above the maximum, the error states what the maximum is.